"Which model name goes in the counting call?" asked a new hire working on a museum's audio-guide generator. The codebase had one function that measured exhibit descriptions and another that sent them to Claude for narration scripts, and each function hard-coded its own model string.

On the Claude API, token counts from the `count_tokens` endpoint (`POST /v1/messages/count_tokens`) are model-specific. The counting request should therefore carry the same model ID that will be used for inference, which is the call where Claude actually writes the script. If the narration runs on `claude-opus-5-6`, the count has to be taken against `claude-opus-5-6` too.

One shared constant keeps both functions aligned. In the Anthropic Python SDK:

```python
from anthropic import Anthropic

MODEL = "claude-opus-5-6"  # also used by the narration call

client = Anthropic()
size = client.messages.count_tokens(
    model=MODEL,
    messages=[{"role": "user", "content": description}],
).input_tokens
```